**Q: Someone posted a link to a Claude chat they'd shared, and part of it looks really problematic to me. How do I flag it?**

You have two ways to report a shared Claude conversation for blocking or removal. The in-product route is the "report" button on the shared content itself. The alternative is Anthropic's standalone reporting form. Both routes apply to all content within a shared Claude conversation, so the passage that concerns you qualifies under either one. Members of the public, as well as Claude users, can report problematic content that another user has shared publicly.